**GUID format for label rules on an Inference hooks server**

Lowercase and brace-free is the form in which label GUIDs reach an AI security server, so a rule table should store them that way. The tenant GUID follows the same format but may be missing: a label that doesn't name exactly one tenant as a GUID yields `null`. These two values are `label_id` and `entra_tenant_id`. They sit on entries of `sensitivity_labels.labels` with `type` `"mip"`, the Microsoft Purview Information Protection label, in the file frames that Inference hooks sends for beta file checks in Claude Enterprise.

```json
{
  "type": "mip",
  "label_id": "33333333-3333-3333-3333-333333333333",
  "entra_tenant_id": null
}
```